**Verification passes for Access Transparency events that name a resource and fails for all the ones that don't. My deserializer fills in empty default structs. Related?**

Very likely. A default struct would serialize as an object of `null` fields, and the transparency log (beta) doesn't store that. When the Activity Feed omits `resource_details` or `actor`, or serves either as `null`, the whole value in the leaf is one `null`.

```
correct: "resource_details":null
wrong:   "resource_details":{"id":null,"parent":null,"type":null}
```

The mistake surfaces often because many access events carry no `resource_details`. Make the field nullable in your types so that a missing object stays missing until you write `null`, and treat `actor` the same way. Both keys are required, so they remain in the leaf.